`.claude-plugin/plugin.json` is the file that carries the version number of the code-modernization plugin, which lives in the anthropics/claude-plugins-official repository on GitHub. The plugin's changelog says that every release gets a new number in this file. The number matters because Claude Code only offers an update to the plugin when it changes. The changelog lists the plugin's changes under release 1.0.0.